**I'm moving a Claude Code hook from a shell script to an HTTP endpoint. There's no exit code 2 over HTTP, so do I return a 403 to block a tool call?**

A 403 isn't the way to do it. HTTP hooks use status codes and response bodies in place of exit codes and stdout, but a non-2xx status generally counts as a non-blocking error rather than a decision. To block a tool call or deny a permission, your endpoint returns a 2xx response with a JSON body that contains the appropriate decision fields for the event. Claude Code parses that body with the same JSON output schema that command hooks use. The event's input reaches your endpoint as the POST request body.